**Q: Why does my inline MCP App have a border in Claude on my phone but none on the web?**

You likely haven't set `_meta.ui.prefersBorder`. When it's absent, inline content in Claude renders borderless on web and bordered on mobile. Set it to `true` or `false` to control the border yourself. This `_meta` object asks for no border:

```json
{
  "_meta": {
    "ui": {
      "prefersBorder": false
    }
  }
}
```

Going borderless means your content runs edge-to-edge with no host padding, so honoring `hostContext.safeAreaInsets` becomes essential.